Resumable Messages support covers three Fable models and three Mythos models. The Fable IDs are `claude-fable-5-2`, `claude-fable-5-1` and `claude-fable-5`. The Mythos IDs are `claude-mythos-5-2`, `claude-mythos-5-1` and `claude-mythos-5`. On any of the six, an application can use this beta feature to continue a turn after it pauses.